**Need a copy-paste shell command to refuse a tool call my managed agent is waiting on. Headers included, please.**

Here it is for Claude Managed Agents over raw HTTP. The feature is in beta, so the `anthropic-beta` header is part of the common set:

```bash
HEADERS=(
  -H "Content-Type: application/json"
  -H "x-api-key: $ANTHROPIC_API_KEY"
  -H "anthropic-version: 2026-10-21"
  -H "anthropic-beta: managed-agents-2026-04-01"
)

curl -X POST https://api.anthropic.com/v1/sessions/$SESSION_ID/events \
  "${HEADERS[@]}" \
  -d '{"events": [{"type": "user.tool_confirmation", "tool_use_id": "sevt_abc123", "result": "deny"}]}'
```

Swap `sevt_abc123` for the `id` of the paused event, meaning the tool-use event that shows `"evaluated_permission": "ask"`. Set `SESSION_ID` to your session's ID. The confirmation has to sit inside the `events` array, as other client events do. Changing `result` to `allow` approves the call instead, while `deny` is the right answer whenever the run is unattended.